An `axt-verify` release fails with exit status `1` when it does not carry the key that the Access Transparency transparency log (beta) is using to sign checkpoints, its signed commitments to log entries. Upgrade it on the switch date, when a new key replaces the ECDSA key. Running the matching release clears the failure. The timing differs for a verifier you maintain yourself: add the new fingerprint and its switch date before that date arrives.